**Effort on Claude Opus 5**

Effort is the primary control for steering Claude Opus 5. The model supports the full ladder of effort levels, which runs in this order: `low`, `medium`, `high`, `xhigh`, and `max`. The top level, `max`, is meant for capability-critical work. All five levels were supported when Claude Opus 5 launched on July 24, 2026.